CrossBeam, an AI permit review system, is the subject of a Code with Claude session whose description appears on claude.com. The description claims that every feature of CrossBeam traces to a recorded conversation with a domain expert, that is, a person with specialist knowledge of the field. The session presents this practice under the name "listen first" and describes it as a method for knowing what to build.